**What are `first_id` and `last_id` actually for in a List Workspaces response? They look like copies of values I already have.**

They do repeat IDs from the page, and they are there to serve as pagination cursors for the Claude API's `GET /v1/organizations/workspaces` endpoint. `first_id` is the first ID in the `data` array, and you can send it as the `before_id` query parameter to get the previous page. `last_id` is the last ID in `data`, and you can send it as `after_id` to get the next page.

Each field is typed as string or null, so check for null before building the next request. Going backward has one restriction: `before_id` isn't accepted with the `user_profile_ids[]` filter, so in that case page forward using `last_id` as `after_id`.